**Q: Agent SDK workshop repo: is the shared library fixed, or can I add my own tools and sub-agents?**

You can add both. The shared library in the `anthropics/agent-sdk-workshop` repository accepts new components, and each kind has its own recipe (a how-to guide) in the `extend/` directory:

- For a new tool in the shared library, follow `extend/add-a-tool.md`.
- For a new sub-agent in the shared library, follow `extend/add-a-subagent.md`.

Neither recipe brings in new concepts. Both apply patterns from the workshop's guided demo and breakouts, so they suit anyone who finished early or wants to continue building after the workshop.